Samuel leads operations at a software reseller and wants his own record of activity in the desktop assistant that his staff use. So far he has been asking team leads for weekly summaries and pasting them into a spreadsheet.

Claude Desktop on third-party (3P) has a better fit: an OpenTelemetry export that the app sends to the organization's own collector, the service that receives the exported data. It is the route for an organization that wants to keep its own audit trail.

The connection is off until the organization sets it up, so Samuel's collector will receive nothing from a default installation. The export is also distinct from the operational telemetry that the app sends Anthropic by default, which consists of crash reports and product analytics. That telemetry goes to Anthropic and can be turned off, while the OpenTelemetry export goes to the collector that his company runs.